**`skill.md` in the Chat SDK × Claude Managed Agents quickstart**

`skill.md` contains the setup walkthrough, gotchas and debugging notes for the quickstart at `managed-agents/chat-sdk` in anthropics/claude-quickstarts. Claude reads it and drives the whole setup when started like this:

```bash
cd managed-agents/chat-sdk
claude "walk me through setting up the Chat SDK and Claude Managed Agents"
```

Among its contents are "getUser is the security boundary" and the porting notes under "Two held streams, no webhooks".